**Q: It's literally one short line, "mode: beginner", in a huge system prompt. Can something that small really hurt prompt caching on the Claude API?**

Yes, because position matters and size doesn't. The cache is a prefix match on exact bytes, and the system prompt renders near the front, right after the tools and before every message. Once "beginner" becomes "expert", everything downstream of that line is invalidated: the remainder of the system prompt and the whole conversation history.

Lines such as "current date: X" and "user name: Z" cause the same damage. Keep the system prompt frozen, with no interpolated values, and deliver those details later in `messages`, where they come after the cached content and leave it intact.